Given a project called `my-project-id` and a workspace with the ID `wrkspc_01AbCdEf23GhIj`, how do the `ant` CLI and the beta SDK client learn about them? For Claude Models on Google Cloud (Anthropic managed), they read the values from the environment:

```bash
export ANTHROPIC_GOOGLE_CLOUD_WORKSPACE_ID="wrkspc_01AbCdEf23GhIj"
export ANTHROPIC_GOOGLE_CLOUD_PROJECT="my-project-id"
```

Update `ant` to the latest version first, because a release that lacks support for the offering pays no attention to `ANTHROPIC_GOOGLE_CLOUD_PROJECT` or `ANTHROPIC_GOOGLE_CLOUD_WORKSPACE_ID`.